**Those suggested next prompts in Claude Code: do they cost tokens, and can I get rid of them?**

They cost a little. With prompt suggestions on, Claude Code sends a short extra request after Claude responds, using the same model as your session, to come up with a suggestion for your next prompt. Because the request reuses the conversation's prompt cache, it consists mostly of cache reads plus a few output tokens.

Claude Code skips the request whenever your account is near its usage limit or has reached it. To stop these requests altogether, turn prompt suggestions off.